**Q: I read that Workload Identity Federation is the keyless way to call the Claude API from a server. My little rented server doesn't hand my process any kind of identity token, though. What now?**

Use a Developer API key. Workload Identity Federation (WIF) depends on an identity provider, a service that gives your code a signed token describing what it is. Platforms such as GitHub Actions, AWS, Google Cloud, and Kubernetes supply one, often under the name OIDC token. A host that gives your code no such token doesn't meet that requirement.

A Developer API key is a secret you create and send with every request. It works with the APIs that call Claude, including Messages, Files, and Managed Agents. In the Claude Console it is labeled simply "API key."